**Q: Upload accepted = CA fully validated? Claude Enterprise MCP tunnel, our own certs.**

Those two things aren't equal. Your certificate authority (CA) can be accepted by an MCP tunnel in Claude Enterprise while still missing one of the requirements. The intermediate CA is a concrete example: it uploads with no error, it isn't the private, self-signed root that the tunnel needs, and each request fails when the tunnel has no other CA.

So go past the upload and also check any server certificate that you issue from that CA. Among other requirements, it must be signed directly by a CA that is active on the tunnel, and its `AuthorityKeyIdentifier` must match the CA's `SubjectKeyIdentifier`.